Unified Claude, the experience that puts chat and Claude Cowork in one conversation, lets you stop Claude or redirect it while a task is in progress. This control is separate from the choice of **Auto** or **Manual** permission mode. When the work has real consequences, for instance sending messages on your behalf or changing important files, watch the task as it runs and review what Claude does.